**Q: How is AI Fluency for Scientists organized? Section list, please.**

The Claude Academy course AI Fluency for Scientists (beta) has six sections, in this order:

1. **Lay the groundwork**: plan your collaboration and your data-sharing rules.
2. **Give AI the context and goals it needs**: make that context persist between sessions.
3. **Build good habits for working with AI**: seven habits that apply to any AI tool.
4. **Learn to work agentically**: hand over a whole workflow.
5. **Find the edge of Claude's evolving capabilities**: see first-hand how far AI can go today.
6. **Set benchmarks for the progress that matters to you**: measure new models on your own tasks.